**We disabled a model for our Claude Enterprise org, yet a job that runs Claude Code with our organization service key can still use it. Bug?**

That is expected behavior. Organization model restrictions, set by disabling models in the claude.ai admin console, cover credentials that belong to a person: they apply when a member signs in to Claude Code or uses their own API key. An organization service key is an organization-scoped credential with no user tied to it, so the restriction doesn't apply to it. The same holds for other organization-scoped credentials. A member on Claude Code v2.1.187 or later who signs in or uses a personal API key will find the disabled model restricted.